"Where is the download link?" a backend developer at a veterinary-clinic software company asks in team chat. She wants an appointment-summary agent to run its shell and file tools on the company's own Kubernetes cluster, and she has searched for an installer without finding one.

Self-hosted Claude Managed Agents fits her goal, and it ships as a release archive whose download is available by request. The request goes to the company's Anthropic account team.

One check comes first. If she belongs to a Claude Console organization that already has access, no new request is needed. She signs in to the Claude Console at https://platform.claude.com, switches to that organization, and reloads the Kubernetes deployment page. After downloading the archive, she extracts it and runs every install command from its top directory.